Once a contract review memo is finished, a team using Anthropic's Commercial Counsel plugin is offered four next steps, two of them conditional. Adding the agreement to the renewal register depends on auto-renewal having been found, and creating a CLM (contract lifecycle management) record depends on a connected CLM. The other two are a tracked-changes redline in .docx format and a stakeholder summary written for the business owner. Offering them is the last step of `/commercial-legal:review`.